A user who needs to decide which columns a contract review grid should have can either start from something ready-made or describe what they want in ordinary words. A natural-language description gets structured by Claude into a typed schema. The ready-made route means choosing a template from `references/`, with M&A diligence standard as the default. Both routes belong to the tabular-review skill of Anthropic's corporate-legal plugin, in the claude-for-legal repository.